**Q: I've been looping over every day of the month and calling the Claude plugin usage endpoint once per day. Surely there's a better way?**

There is. Pass `starting_date` to the beta `GET /v1/organizations/analytics/plugins` endpoint and it switches to range-rollup mode, the same way the analytics `/skills` endpoint does. Rollup mode returns one row per entity, aggregated over the whole range, in place of a single day's figures.

```
GET /v1/organizations/analytics/plugins?starting_date=2026-02-01&ending_date=2026-03-01
```

`starting_date` is a UTC date in YYYY-MM-DD format, it is inclusive, and it can be no earlier than 2026-01-01. The example covers all of February because `ending_date` is exclusive. Drop the `date` parameter when you do this, since a request uses either `date` or `starting_date`, not both.